"Limit Claude Tag to specific channels" is the part of the Claude Tag documentation that explains how to limit one-to-one direct messages and a Slack Enterprise Grid's shared channels. It is found at https://claude.com/docs/claude-tag/admins/restrict-access#limit-claude-tag-to-specific-channels. An organization needs it because the procedure for turning Claude Tag off by default in Slack turns Claude off in unapproved channels and group direct messages but doesn't cover one-to-one direct messages.